Tomás administers deployments for a school district's scheduling tool. He controls how the TypeScript service is configured and launched, but an outside contractor owns the application code. Following the last upgrade, extra spans for Anthropic calls began appearing among the service's exported traces, and he would like them off without waiting for a code change.

The spans are produced by the OpenTelemetry tracing that the google-cloud-sdk package in Anthropic's TypeScript SDK gained in version 0.1.0, dated 2026-10-14. If the app registers a global tracer provider, the SDK creates spans with it; requests also get trace context headers from the global propagator. Tomás can disable the tracing with a setting:

```
ANTHROPIC_OPEN_TELEMETRY=false
```

This is the alternative to passing `openTelemetry: false` to the client. Either one disables the SDK's tracing, and the client option is the one that would have required the contractor to edit the code.